**Two score series on one chart**

An engineer wants to plot every result that a Claude API eval has produced since spring, but the scoring function was rewritten in between. Numbers on either side of that rewrite cannot be compared with each other. Keeping cases and grader under a single version shows where such a break falls. Add pinned dependencies and a specified environment, and the eval meets the harness requirement of being reproducible over time.